A QA tester has been handed a redesigned password-reset message and told to check it before release. He wants to send a trial copy and then look at what arrived, with help from his AI assistant.

Mailtrap calls its email testing service the sandbox, and the Mailtrap MCP (Model Context Protocol) server, listed as a plugin in the Claude marketplace, has three tools for sandbox messages:

```
send-sandbox-email
get-sandbox-messages
show-sandbox-email-message
```

They fit the tester's steps one by one. `send-sandbox-email` sends the trial message into the sandbox, `get-sandbox-messages` retrieves the sandbox messages, and `show-sandbox-email-message` displays a single one. The sandbox sending tool is distinct from `send-email`, the same server's tool for ordinary sending, so the tester uses the name that contains "sandbox" for his test.